A `tool_addition` entry appears in the `tool_changes` array of a `compaction` block, the summary block under the Claude API's compact-2026-09-04 beta. It reports a tool that the compacted range made available, and it is to be sent back unchanged. Its `tool` field is a `tool_reference`, an `mcp_tool_reference`, an `mcp_toolset_reference` or a `tool_definition`. The last of these carries, by value, the definition in effect at the end of the range.

```json
{
  "type": "tool_addition",
  "tool": {"type": "mcp_toolset_reference", "server_name": "my-server"}
}
```